File names can change when Anthropic's Compliance API packs an Artifact version's files into a ZIP: any name unsafe to save or open on every operating system is altered. A lookup by `original_path` can therefore miss a file. The path inside the archive, built from the top-level folder, `files/` and the original path, is stored in `exported_as`, which is the field to use. Both sit in each `files` entry of the `files.json` index, next to `sha256` in lowercase hex, the pre-compression `size_bytes` and `mime_type`.